Priya had just started contributing to an open-source tool built on the Model Context Protocol (MCP), and she kept guessing where to raise things: chat, forum, or tracker. She wanted to know whether the project had ever written the rules down.

It had. SEP-994, titled "Shared Communication Practices/Guidelines," is the MCP proposal that sets the community's communication strategy and framework. It is a Process-type SEP, created on 2025-07-17 by @localden, with no sponsor, and was submitted as PR #1002 in the `modelcontextprotocol/modelcontextprotocol` repository. It covers three things Priya needed: which channels are official for contributor communication, how each one should be used, and how decisions get documented. SEP-994 has Final status and is kept as a historical record of the accepted design.